A landscaping contractor's developer wants to store Claude's instructions for one pilot Slack channel from code and is unsure which pieces of information to gather first.

The Claude Tag API (beta, Claude Enterprise only), which configures Claude as a Slack teammate, sets up a channel in two steps:

1. List the connected workspaces and copy `slack.workspace_id` from the response. This is Slack's own ID for the workspace, such as `T01ABCD2EFG`.
2. Create the channel, sending that workspace ID, the Slack channel ID, and any settings. The channel ID, such as `C05HJKL6MNP`, appears in the channel's details in Slack.

Setup gives the channel an ID in the API and stores its settings. It does not add Claude to the channel in Slack. If the channel was already set up, the second step replaces the settings sent and keeps the others.